**Questions From a First Session With the `ant` CLI**

*How do I find out which Claude API commands exist?*

Run `ant --help` to see all resources. Commands take the shape `ant <resource>[:<subresource>] <action> [flags]`, and any subcommand lists its flags when `--help` is appended:

```bash
ant --help
ant models list --help
```

*I ran `ant models list` and got an interactive view. What is it?*

That is the interactive explorer, a terminal interface for folding and searching large responses. List and retrieve commands open it by default in a terminal. Use the arrow keys to open and close nodes, press `/` to search and press `q` to leave. `--format explore` requests it explicitly.

*How do I learn which fields I can pick out?*

Browse a response in the explorer, then name the fields in `--transform`. That flag takes a GJSON path, an expression that filters or reshapes JSON before it prints. On a list endpoint the path is applied item by item rather than to the surrounding envelope. For agents, which are a beta resource:

```bash
ant beta:agents list --transform "{id,name,model}" --format jsonl
```

Each agent prints as one JSON line holding those three fields.

*Can I get YAML from a list or a stream?*

Yes. `--format yaml` turns list items or stream events into one YAML list that a YAML parser accepts.

*Why did my YAML list turn into plain text lines?*

The command probably combined `--format yaml` with `--raw-output`. Together they print the strings that `--transform` selects as plain lines in place of a YAML list.